**Terms accepted: can the rest of EFS setup begin?**

*Our admin accepted the Enterprise Frontier Safeguards terms this morning for Claude Models on Google Cloud (Anthropic managed). I've got a free afternoon and figured acceptance was the green light, so can I just push on with the setup?*

Not yet. Accepting the terms is only the first step. On Claude Models on Google Cloud (Anthropic managed), the remaining setup steps for Enterprise Frontier Safeguards (EFS) come from your Anthropic account team, so ask them for those steps now. The signal to begin is the team's confirmation that your organization can offer EFS to your customers. If the steps reach you before that confirmation does, wait for it. Companies on Claude Platform on AWS follow the same rule.